Before a reply goes out signed "Priya," a Claude agent has two acceptable paths. Priya can read and approve the text, or the text can say plainly that an assistant wrote it for her. With neither in place, the agent is instructed not to send it under her name. Anthropic includes this instruction in the "Payments, account numbers, and financial records" block, a passage for agent system prompts that covers messages along with account numbers, check claims, report figures and payments. The block guides Claude and does not enforce the rule.